# Migration Memo: Agents That Still Request Fast Mode on Opus 4.7 or Opus 4.8

**To:** owners of agent configurations on Claude Managed Agents (beta, header `managed-agents-2026-04-01`)

**Why you are receiving this.** Fast mode, the option selected by `speed: "fast"`, no longer exists for Opus 4.7 or Opus 4.8. A configuration that pairs either model with that setting gets an error back. If one of your agent definitions does this, change it in one of two ways.

**Option 1: keep fast mode and change the model.** Within Managed Agents, the setting is available here:

| Model | Claude API | Claude Models on Google Cloud (Anthropic managed) |
| --- | --- | --- |
| Claude Opus 5.5 | yes | yes |
| Claude Opus 5 | yes | no |

A team that runs on Google Cloud therefore needs Claude Opus 5.5. The `model` value on agent create has to be an object, with the model name under `id`:

```python
model={"id": "claude-opus-5-5", "speed": "fast"}
```

The table covers Managed Agents only. Availability for Messages API requests and for other platforms is a separate question, so do not carry these rows over to them.

**Option 2: give up fast mode.** When an agent needs no special settings, `model` can shrink to a plain string:

```python
model="claude-opus-5-6"
```

An agent created this way uses `standard` speed. The string has no room for options, so return to the object form as soon as the agent needs `speed`, `effort` or `inference_geo`.

**What to search for.** Look through your agent definitions for `speed` and check the `id` beside each match. Any match with Opus 4.7 or Opus 4.8 must change, and so must a Claude Opus 5 match that is meant for Google Cloud.